**`scope` on `platform_api_key_created`**

The `scope` field of a `platform_api_key_created` activity, returned by the Claude Compliance API's `GET /v1/compliance/activities`, says where the created API key belongs. It takes one of two forms. A key in one workspace has the workspace form, which includes the workspace's ID even when that is the organization's default workspace:

```json
{"type": "workspace", "workspace_id": "wrkspc_..."}
```

An identity-linked key with no workspace belongs to the whole organization:

```json
{"type": "organization"}
```

Activities recorded before the field was introduced may lack `scope`.